**Any way to tell my Claude Code login is dead before a prompt errors out?**

Yes. Run `/status` at the Claude Code prompt and look at the `Login` row. If your stored claude.ai login has expired, that row reads:

```text
Expired — log in again
```

This lets you spot the problem without waiting for a model request to fail with an error such as `Login expired`. If you see that text, run `/login` to sign in again, and then send your prompt.